**`(tool_result) changed` and `(tool_use) changed` in `prefix_diff.py`**

`prefix_diff.py` compares a pair of Claude API requests to locate edits that break preserved thinking, the reuse of earlier `thinking` blocks. Two of its lines concern tools:

```
messages[i] (user) content[j] (tool_result) changed at char N
content[j] (tool_use) changed
```

The first indicates `tool_results_rewritten`, whose usual source is truncation of tool results applied to earlier turns. The second indicates `tool_use_rewritten`, which typically traces to an input normalizer or a `to_dict` call on tool calls.